**Long-running jobs in the QuickDesign CLI**

The QuickDesign CLI is polling-only, with no inbound webhook into the user's laptop. Its README says that video generations and Advantage+ batches (16 ad concepts at once) commonly take 5–15 minutes, and it offers three ways to handle them: block in the foreground, fire-and-forget and resume later, or run the command in the background. The background option looks like this:

```bash
nohup quickdesign video generate ... --wait -o ./out.mp4 > job.log 2>&1 &
tail -f job.log
```